While brainstorming puzzles in an escape-room design tool, a user asks for something that gets declined, and the app stores that exchange and carries on from it like any other. With hand-managed message threads (beta `message-threads-2026-08-12` on Claude's Messages API), a refusal should end the thread. In Python code calling `claude-opus-5-6`, the check comes before any bookkeeping:

```python
if reply.stop_reason == "refusal":
    previous_id = None
    return reply
```

Clearing `previous_id`, the stored id that continue requests point to, means the next turn opens a new thread from the app's own `history`. Returning early keeps the refused turn out of that history. On the next turn, the app leaves out the refused messages or rephrases them. One obligation survives: if the history ends with a `tool_use` awaiting an answer, say a room-layout lookup, the next request must still supply its `tool_result`.